Suppose you have just applied `./agents/summarizer.md` with `ant apply`, the `ant` CLI command that manages Claude Managed Agents resources as repository files, and now you need the agent's ID. Search for the file's path rather than for a display name: applied resources are listed by the file that defines them, each with an `id` field. That listing is the `resources` object in `claude-lock.json`. The environment's ID is found the same way, under the entry for its own file.